**Q: I got a `diagnostics` object back, but `cache_miss_reason` inside it is null. Does that mean there was no miss?**

No. A null `cache_miss_reason` means the diagnosis is still pending: the Claude Messages API serialized the response before its background comparison completed. When `diagnostics.cache_miss_reason` does have a value, it explains why the prompt cache could not fully reuse the prefix from the earlier request, which is the one identified by `diagnostics.previous_message_id`.

Keep the two nulls apart. If you supplied `diagnostics` in the request and the whole `diagnostics` field comes back `null`, no prompt-cache divergence was detected. If `diagnostics` is an object and only `cache_miss_reason` is `null`, you don't have an answer yet, so don't record that response as a clean cache hit.